No pagination loop is needed to collect the workspaces where a federation rule is explicitly enabled, because the Claude API sends every enablement back at once. Passing `limit` does not shorten the list, passing `page` does not move to another slice of it, and `next_page` never holds a cursor: its value is `null` each time. This is how the beta List Federation Rule Workspaces endpoint behaves, at `GET /v1/organizations/federation_rules/{federation_rule_id}/workspaces`.